**Q: How does my firm's contract and document data get into Claude? What's the mechanism?**

The mechanism is the Model Context Protocol, usually shortened to MCP, which Anthropic describes as an open protocol. According to Anthropic's Claude for legal teams page, plugins for legal data use MCP to bring three kinds of material into Claude: contract systems, document repositories, and matter data. In Anthropic's wording, legal plugins combine tools, skills, and integrations to tune Claude to an industry. A firm that wants Claude to work from its stored agreements or matter records would bring that data in through these MCP-based plugins.